A teacher who wants an animated explainer of a gear train needs two things from a model: reasoning about how physical parts fit and work together, and code that builds the animation. The code-writing approach also extends to simulations and 3D scenes. Both the physical reasoning and the building of such visuals through code are new capabilities of Claude Opus 5.6.